**`schema_enforcement_failed` and the `error` event: two signs of a schema mismatch**

`schema_enforcement_failed` is how a response can stop, on models later than Claude 5.5, in the rare case that output doesn't match your schema. If a stream has already delivered part of a strict tool call, the response can stop with an `error` event instead. On a Claude API message thread (beta, server-held conversation), either signal means two things: leave the response's tool calls unexecuted, and don't send a continue request, even when the API stored that response. A stream that drops while a strict tool or JSON output format is in use gets the same treatment.